An agent permitted only `docs.example.com` gets an error result when it fetches a page from `api.example.com` or from `example.com` itself, because a subdomain entry leaves out its parent and its siblings. Listing the parent `example.com` admits all three hosts, and `www.example.com` too, as `www.` is just another subdomain. This itself-plus-subdomains rule is how Claude Managed Agents reads each entry in `allowed_domains` and `blocked_domains` for its `web_fetch` and `web_search` tools.